**A teammate slipped 25 extra cases into our Claude eval after the cost estimate got signed off. It's a small bump, so do we just run it?**

Redo the estimate first. The accepted formula, `N cases × R reps × C` (with R repetitions per case and C the cost per case), is an agreement about specific counts, and those counts are what you run. Any change to the number of cases or the number of reps means presenting a fresh estimate before starting.

There's a second step after the full run completes. You now have a measured cost, so find every place where the projected figure was recorded, such as a ticket or planning note, and replace it with the measured one.